A solutions architect at an agency builds store assistants for several retail clients. Before recommending a Claude Code add-on to her colleagues, she wants to know which topics its built-in guidance covers.

The commerce-builder plugin in Anthropic's anthropics/commerce-agents repository ships six skills, each a set of rules for one area:

- `commerce-architecture`
- `commerce-prompt-caching`
- `commerce-ui-tools`
- `commerce-trust-safety`
- `commerce-evals`
- `commerce-merchant-operations`

Between them, they address how an agent is structured, keeping prompts and tool lists stable for the cache, presentation tools and components, safety matters such as fencing and identity, evaluation cases and scorers, and staged merchant changes with host approval. Her colleagues do not need to invoke them by name, because a skill loads when a conversation matches its description. The six skills sit alongside the plugin's four commands.